AWS CLI version `2.13.23` is the minimum for the setup that precedes calling Claude on Amazon Bedrock's `bedrock-runtime` endpoint; any newer version also qualifies. The setup takes for granted that an AWS account exists and has programmatic access configured. Once the CLI is installed, credentials come from one of two places. The developer either runs the AWS configure command or opens **Command line or programmatic access** in the AWS dashboard and follows the directions in the modal window.